**My Managed Agents session is already running. Can I just update the agent's `system` field to give it a new rule?**

No. In Claude Managed Agents, the agent's own `system` field cannot change during a session. To add a system instruction partway through, send a `system.message` event. The instruction applies to that turn and to all later turns, so it is not a one-turn override.

This event is the Managed Agents form of a mid-conversation system message. The mechanism differs from the Messages API, where you get the same kind of mid-session instruction by appending a message with `role` `"system"` to the `messages` array.